Tsukumo Labs' Code with Claude session description makes an argument about where Claude-powered products get stuck. For most of them, it says, the bottleneck is neither the model nor the harness, meaning the software that runs the model. It points instead to "the missing observation layer upstream of every prompt." The company's own work starts from observation of this kind: it takes opt-in desktop traces and turns them into reviewed specs that run as Claude-powered agents.